Four services at an online bookstore talk to Claude: checkout in Java, the storefront in PHP, a back-office app in C# and a shipping worker in Go. The lead wants each to receive no more than one tool request per response, but searching the SDKs for the snake_case spelling from a Python example finds nothing.

The setting exists in all four under language-specific names. The Claude API field `disable_parallel_tool_use` is spelled:

- `disableParallelToolUse` in the Java and PHP SDKs
- `DisableParallelToolUse` in the C# and Go SDKs

Under any spelling it is part of `tool_choice`, not a top-level request parameter. Set to `true` with type `auto`, it limits Claude to at most one tool call. With type `any` or `tool` it means exactly one call, and models without forced tool use answer those types with a 400 error.